**Q: I was about to write a job that checks Claude Security every few minutes for new vulnerabilities. Is there something that tells my system right away instead?**

Webhooks do this. A webhook sends an event to your system when something happens, so your system doesn't have to ask. You create webhooks in Claude Security settings, and they push new-finding events into your own systems in real time. A finding is a vulnerability that Claude reports, and new ones can appear after the baseline scan because Claude checks for new commits and scans continuously. For pulling findings into a ticketing or reporting tool and resolving them there, the Claude Security API is the matching option. Claude Security is a beta feature for Claude Enterprise accounts.